The Zillow plugin for Claude can be used without a Zillow account. Its listing in the Claude marketplace ends its description with the sentence "No Zillow account required." That line follows the plugin's described features, which include searching U.S. homes and rentals, looking up property details by address, viewing Zestimate home value estimates, and calculating affordability and monthly mortgage payments.